A recipe app built on the Claude API might want to recommend dishes whose descriptions are similar in meaning. The vectors behind that feature, called embeddings, cannot be generated by an Anthropic model, because Anthropic offers none for this purpose. The team needs an outside vendor and should compare several against its own use case before picking. One candidate, and the example that Anthropic's documentation follows, is Voyage AI by MongoDB.